Reviewing a rotation student's proposal, a lab head notices that the two hardest steps both arrive years in. He wonders whether that is normal or a reason to worry.

A worked example in the risk assessment skill of Anthropic's bio-research plugin matches the case. The skill scores each assumption from 1 (very likely) to 5 (very unlikely) and records the months needed to test it. In the example, a single-cell RNA-seq (scRNA-seq) project on enteroendocrine cells carries two assumptions at the top of the scale:

1. "New cell types can be validated experimentally" (Risk 5, 24 months)
2. "Knockout will yield biologically relevant phenotype" (Risk 5, 30 months)

The verdict is direct: two risk-5 assumptions at 24+ months is a red flag. By that standard, the lab head has grounds to send the proposal back for mitigation before work starts.